**Q: Someone on my team says tool use doesn't work in Claude batches at all. My requests define tools, and a few also use the wait tool. Who's right?**

Your teammate is overstating it. Claude's Message Batches API supports most Messages API features, and tool use is among them, along with vision and prompt caching. Requests that define ordinary tools can be batched.

The exception is async tools, and it affects you. A batch request can't use the wait tool, and it can't put `status` on a `tool_result`. The requests that rely on the wait tool have to stay out of the batch or be rewritten without it. Check the rest for `stream`, `speed`, `fallbacks` and `max_tokens: 0` too, since a batch request can't set those either.